Domain entries in a Claude Tag Bundle, the rules that allow or block Claude's network requests to named hosts, depend on Agent Proxy. That component is Claude Tag's network layer: a matching allow entry lets a request through it, and a block entry refuses the request. A self-hosted environment might bypass Agent Proxy, where an environment is the sandbox that Claude works in. Entries are managed with the Claude Tag API, which is in beta and available to Claude Enterprise organizations only.